**Questions about per-session Managed Agents sandboxes on GKE**

*Is Kubernetes required to give each Claude Managed Agents session its own self-hosted sandbox?*

No. Managed Agents (beta) offers three setups for this. With the `cma-sandboxes` Helm chart, Anthropic's dispatcher claims work and starts a pod for each session on your Kubernetes cluster. With a spawn script, the `ant` CLI claims the work and calls a script of yours, which can launch a sandbox on any platform. With the SDK poller, code that you write both claims the work and launches the sandbox.

*Which Google Kubernetes Engine (GKE) versions does the Helm chart accept?*

The cluster must run GKE 1.35, or 1.36.3-gke.1767000 or a later 1.36 version.

*Why does the chart call for a maintenance exclusion on GKE?*

Sandboxes can fail after GKE automatically upgrades a cluster to the next minor version. An exclusion that blocks minor version upgrades prevents that automatic step, and it should be in place before the chart is installed.

*Can the exclusion stay forever?*

It can't. Its longest possible term ends when support ends for the cluster's minor version. Upgrade the cluster yourself before the exclusion runs out, following the GKE upgrade steps in the install guide in the `anthropics/anthropic-cli` GitHub repository.

*Will pods be waiting for new sessions on GKE?*

They won't. The warm pool is a set of pods kept ready for new sessions, and `sandbox.warmPoolSize` sets its size, two by default. The chart maintains it on Amazon EKS and other clusters, but not on GKE.